After picking apart an accuser's letter, a podcast network's counsel realizes nobody has asked the harder question: did the network actually do something wrong? Step 3 of receive mode in the cease-desist skill, part of Anthropic's ip-legal plugin in the claude-for-legal repository, turns to the recipient's own exposure.

Claude is told to work through four questions. The first is an honest look at whether the recipient is infringing, based on what the record shows. The second weighs the cost of compliance against the cost of a fight. The third asks whether the sender is a troll or a real claimant, such as a repeat plaintiff or someone running a recent letter campaign, with public dockets checked if time permits. The last covers stakes beyond the dispute: brand equity, customer relationships and precedent for similar inbound cease-and-desist letters.